Before a literature review is submitted, every quotation that the argument depends on should be compared with the original paper, word for word, by the author. This check applies even when an AI assistant has tracked the evidence well. For researchers working with Claude, the practical approach is to let Claude point quickly to where the relevant passage sits and then to read the paper's own text to make sure the quoted wording is exact.